`CLAUDE_CLIENT_ID` in the URL below stands for the client ID that your server uses for Claude. It isn't the client ID of the OAuth app that you set up in the Claude Console. The URL is an example of the request that arrives in connector sign-up with Claude (beta): after a person who is adding your connector clicks **Continue with Claude**, Claude sends their browser to your authorization endpoint and includes `idp_hint=claude`.

```text
https://auth.example.com/authorize?response_type=code&client_id=CLAUDE_CLIENT_ID&...&idp_hint=claude
```